**Q: When I need the exact path of a Zoom Docs endpoint, I can just copy it from the examples folder in the Zoom plugin's rest-api skill, can't I?**

The plugin's own guidance says otherwise. In the Zoom plugin from Anthropic's knowledge-work-plugins repository, the Zoom Docs reference file, `zoom-docs.md`, is the place for endpoint discovery and inventory. Its methods and paths are generated from the `paths` object of the official Zoom API Hub. The same file says that the rest-api skill's `../examples/` directory is there for orchestration patterns and should not be treated as the canonical source of path names. Take a path such as `/docs/files/{fileId}/children` from the reference, and use the examples for orchestration patterns.